Lawstronaut is a plugin listed in the Claude marketplace. It connects Claude to the Lawstronaut MCP, a server for legal data that uses the Model Context Protocol (MCP). The marketplace listing describes that server as "a fast, developer-friendly Model Context Protocol server." The listing page carries an "Add to Claude" link, and it names the legal material the server reaches, such as legislation, regulations and case law.